**Q: Fresh Linux box. What do I install before building against the Zoom Video SDK?**

The Zoom plugin's `video-sdk/linux` skill, in Anthropic's knowledge-work-plugins repository, installs its prerequisites with apt. The build tools are `build-essential`, `gcc` and `cmake`. The libraries are `libglib2.0-dev`, `liblzma-dev`, several `libxcb-*` packages, `libgbm1`, `libxtst6`, `libgl1`, `libnss3`, `libasound2` and `libpulse0`. It also has you create a log directory at `~/.zoom/logs`. Qt5 is bundled with the SDK, so system Qt5 should not be installed.

```bash
sudo apt update
sudo apt install -y build-essential gcc cmake
sudo apt install -y libglib2.0-dev liblzma-dev libxcb-image0 libxcb-keysyms1 \
    libxcb-xfixes0 libxcb-xkb1 libxcb-shape0 libxcb-shm0 libxcb-randr0 \
    libxcb-xtest0 libgbm1 libxtst6 libgl1 libnss3 libasound2 libpulse0
mkdir -p ~/.zoom/logs
```